**Q: What does a minimal message thread look like in Python, and when does the first API call actually happen?**

Message threads (beta) let the Claude Messages API keep a conversation briefly so that later turns upload only new messages. With `anthropic` 2.2.0 or later:

```python
import anthropic

client = anthropic.Anthropic()

thread = client.beta.messages.thread(
    model="claude-opus-5-6",
    max_tokens=16000,
    system="You are a support agent for Acme. Keep replies short.",
)

thread.send({"role": "user", "content": "Hi! I have a question about an order."})
reply = thread.send({"role": "user", "content": "How long does standard shipping take?"})

for block in reply.content:
    if block.type == "text":
        print(block.text)
```

Building the helper makes no request at all. The first `thread.send(...)` creates the thread on the server, and each subsequent call continues it. You read the reply's `content` blocks as you would for any message.